Every message to a birdwatching companion app opens with the same long field guide, and the developer wants to know what storing and reusing that opening will cost. Anthropic's price list for Claude shows three unfamiliar columns next to input and output.

All three belong to the prompt cache, which holds a prompt prefix (the opening part of a prompt, here the field guide):

- **5m cache writes** is the rate for writing the prefix to the 5-minute prompt cache.
- **1h cache writes** is the rate for writing it to the 1-hour prompt cache.
- **Cache hits and refreshes** is the rate for reading the prefix from the cache. The read also refreshes the prefix.

On Claude Sonnet 5.6, those rates are $2.50, $4 and $0.10 per million tokens. Each model has its own figures, and the read price differs by model.